Before a demo, a product manager at a travel startup asks a developer which permission setting their agent's tools have. The developer, Aisha, did not configure the agent and would prefer to read the setting than to guess.

She fetches the agent with Get Agent (`GET /v1/agents/{agent_id}`), the Claude API's beta Managed Agents endpoint, and looks at the `tools` array. In the example response it contains one toolset:

```json
"tools": [
  {
    "configs": [],
    "default_config": {
      "enabled": true,
      "permission_policy": {"type": "always_ask"}
    },
    "type": "agent_toolset_20260401"
  }
]
```

The entry's `type` is `agent_toolset_20260401`. It has a `configs` array, empty in this example, and a `default_config` object with `enabled` set to `true` and a `permission_policy` of type `always_ask`. Aisha finds her answer at `default_config.permission_policy.type` in her own agent's response.